`"is_error": True` on a `user.custom_tool_result` event reports a failed custom tool to a Claude Managed Agents session (beta). A call stays open until it has a result, so the client should catch an exception from the tool's code and still send a result, with text describing the failure. In this Python example, `run_deploy` is the developer's own code:

```python
def deploy(call_id: str, tool_input: dict[str, object]) -> None:
    try:
        text, is_error = run_deploy(tool_input), False
    except Exception as error:
        text, is_error = f"Deploy failed: {error}", True
    client.beta.sessions.events.send(
        session_id,
        events=[
            {
                "type": "user.custom_tool_result",
                "custom_tool_use_id": call_id,
                "content": [{"type": "text", "text": text}],
                "is_error": is_error,
            },
        ],
    )
```